The head of a university research computing group emails new students a list of which models to pick and which to avoid. Few read it, and he wants Claude Desktop on 3P (third-party) configured to match the list.

Model selection is managed with six keys in the Connection category:

- `modelDiscoveryEnabled`: Model discovery
- `inferenceModels`: Model list
- `deniedModels`: Disabled models
- `modelPrefer1mContext`: "Use 1M wherever it's available"
- `defaultModelEffort`: Default model effort
- `alwaysStartWithDefaultModel`: Always start with the default model

For his emailed list, `inferenceModels` and `deniedModels` are the closest match. Unless labeled otherwise, each key can be set in an MDM profile or the local configuration file, or returned from a bootstrap server. All six also work with Admin Console deployments.